Lift-pass prices at a ski resort are updated each season from a spreadsheet, with Claude doing the conversion. The developer described the job in one dense paragraph, with "also sanity-check the data" buried in the middle, and some runs went straight to publishing.

In an Agent Skill, the packaged instructions that Claude reads from a `SKILL.md` file, a complex operation should be broken into clear, sequential steps. Explicit steps prevent Claude from skipping critical validation. Anthropic's example workflows share a layout: the checklist comes first, then every step gets a bold heading with instructions below it.

````markdown
```
Task Progress:
- [ ] Step 1: Read the price sheet
- [ ] Step 2: Map prices to pass types
- [ ] Step 3: Validate mapping
- [ ] Step 4: Publish
```

**Step 3: Validate mapping**

Fix any validation errors before continuing.
````

Steps 1, 2 and 4 each get a heading of the same kind, so the price check is a numbered stage between mapping and publishing.